A graduate student in ecology has a database of field observations split across a dozen tables. For a progress update, her advisor wants to know how many records each one holds.

The `/explore-data` skill in Anthropic's Data Analyst plugin gives a pattern for row counts among its schema discovery queries, which are meant for use with a connected data warehouse:

```sql
SELECT COUNT(*) FROM table_name
```

The skill calls this a general pattern, while its queries for listing tables, column details and table sizes are marked as PostgreSQL. It is run per table: `table_name` is replaced with the name of one table, and the query is repeated for each of the others. For the student's dozen tables, that means a dozen runs, each returning the number of rows in one table.